**Q: Could I skip OAuth and use my personal Linear API key to make the Claude agent mentionable in issues?**

A personal `LINEAR_API_KEY` won't do it. In the Linear × Claude Managed Agents bridge, the agent shows up in Linear's @-picker because OAuth creates an app user in the workspace, and that happens through this combination of parameters:

```
scope=app:assignable,app:mentionable
actor=app
```

The quickstart's setup guide singles out `actor=app` as the load-bearing parameter. It also notes that the bridge must post its replies back as the app, using the OAuth token.